**Q: Checking my understanding of anthropics/commerce-agents: after the model calls a display tool, it never sees the filled-in card data that goes to the browser. Is that right?**

That is right. Presentation tools, the tools that show UI components, all go through one runner, `run_presentation` in `commerce_common/presentation.py`. It takes a call that the executor has already validated, enriches it with server-side facts, and emits the `ui` event. The two audiences then get different things. The host alone receives the enriched payload. The model reads the executor's `displayed_text` together with any notes from the component's enrich hook, such as a note that names ids the hook dropped.